**We pinned one `axt-verify` release long ago, figuring a log verifier never needs updates. Any risk in that?**

There is, and it comes from leaf versions. Each event in the Access Transparency transparency log (in beta) is stored as a leaf, and the first byte of a leaf entry is its version, which says which set of fields the leaf commits to. One log can hold several versions. You don't have to track them per event, but your release must be able to rebuild the newest version your log writes.

An older release that cannot rebuild a version fails every event whose leaf has it. You see exit status `1` and an inclusion proof that does not reproduce the signed root hash. Those failures clear once you run a release that rebuilds the version.